**An outside vendor wrote one of our Agent Skills for Claude, and we vetted it last quarter. They just sent an improved release. Does our earlier approval carry over?**

It doesn't carry over. Every update to an Agent Skill counts as a new deployment, so the vendor's release needs a full security review, the same as a Skill you had never seen. That review includes reading `SKILL.md`, the referenced markdown files and any bundled scripts, and checking for adversarial instructions, network calls and hardcoded credentials. Security review is only one of the gates. Run the full evaluation suite, meaning your complete set of test queries for the Skill, before promoting the new version. The same rule applies to updates from internal authors.